**Starting a Remote Control session remotely**

Remote Control in Claude Code lets you start a session on your own computer from another device, provided the computer is awake and a folder on it has been made available. At claude.ai/code, open the environment selector and choose your computer or folder under **Remote Control**, or your computer under **Other machines**. After selecting a computer, you can click the folder shown beside the selector to pick a different one. In the Claude app, open the **Code** tab, tap your computer in the **Devices** list, and choose the folder. Send your first message once the folder is chosen.